A video-transcoding service reports job progress to Claude. Its developer added a progress field to each tool answer, but a library helper still stamps an error flag on every block, and now the requests bounce.

The Claude Messages API rejects a `tool_result` block that has both `status`, the field that async tools use, and `is_error`. The 400 error reads `` `status` and `is_error` cannot be sent together ``. The value of the flag makes no difference: `is_error: false` triggers it too.

To fix this, the developer keeps `status` and deletes `is_error`. A transcode that went wrong is marked by setting `status` to `"failed"`, with text in `content` that says what failed. Since an SDK helper is the thing setting `is_error` here, he stops using the helper for these results and builds the `tool_result` block himself.